Ask Claude, the administrators' question panel in Claude for Government, withholds several kinds of values from Claude on every question. Tokens, keys, and values that the admin portal masks aren't given to it. For a list or free text that an administrator types into a setting, Claude is given how much is saved, such as "2 hosts", and not what is saved.